Switching clouds is the workaround proposed at a home-care agency. Its visit-note summarizer processes protected health information (PHI), the company has a Business Associate Agreement (BAA) with Anthropic, and a developer guesses that some platform will let that agreement open Anthropic's approval-only safeguards program.

No platform does. For Enterprise Frontier Safeguards (EFS), which is in beta, accepting the terms on Claude Platform grants access only to organizations that don't process PHI, and a BAA leaves that rule unchanged. Claude Platform on AWS and Claude Models on Google Cloud (Anthropic managed) apply the same PHI limit. The other two options close entirely: a company with a BAA can't currently get EFS on Amazon Bedrock or on Claude Models on Google Cloud (Google managed). The summarizer's organization can't receive EFS while it processes PHI.